A graduate student installed Claude Desktop from the Microsoft Store and tries to add the department's compute server for a remote session. The connection fails without any question about trusting the server, although IT says the department's certificate authority is already set up on the laptop.

A Microsoft Store install connects with the built-in SSH client unless `sshTransport` is `system-openssh`. That built-in client needs the host's key in the device's `~/.ssh/known_hosts` as a plain entry. It doesn't prompt to accept a new key, and it doesn't evaluate `@cert-authority` entries, so the department's authority doesn't help here. The student should connect to the server once from a terminal and then add the host in Claude Desktop. Administrators whose users rely on the built-in client should give everyone that instruction.